Marisol produces media for a university's online symposium, and she wants a script to send her team's files to Zoom Events instead of uploading them by hand. Some of them she plans to send in parts.

The Zoom plugin's classic OAuth scopes reference, in Anthropic's knowledge-work-plugins repository, lists the permission her script must request. The scope `zoom_events_file:write` is described as "zoom events file upload". Its counterpart `zoom_events_file:write:admin` is described as "zoom events file upload account level".

Either scope covers the same three APIs: Upload events file, Upload events multipart files, and Initiate and complete the multipart file upload. The first suits a file sent in one piece, and the two multipart APIs cover the files she sends in parts. What sets the two scope names apart in the reference is the account-level label on the `:admin` form.